An infrastructure engineer for a Claude-based helpdesk product names her deployment role `anthropic-efs-deployer` so teammates can tell what it is for. Every S3 call that role makes against the customer's bucket is denied.

The name causes it. On Claude Platform, the bucket policy of an Enterprise Frontier Safeguards (EFS) customer-held Amazon S3 bucket denies `s3:*` to any IAM role named `anthropic-efs-*` unless three things hold: the role lives in the bucket's own AWS account, it has no path, and it matches `anthropic-efs-<role_digest>-*`. The `role_digest` is 20 characters derived from `organization_id`, `user_profile_id` and `bucket_name`.

Two statements enforce this. `OnlyThisStacksAnthropicRoles` refuses such names outside the account or the digest pattern, and `NoAnthropicRoleUnderAPath` refuses them under a path.

She should use a role with `anthropic-efs-` absent from both its name and its path. The same applies to the role that runs Terraform.